A junior developer at a bookkeeping firm has an invoice panel that misbehaves inside the chat. Something is clearly being refused, yet the browser console he opened for the main app gives him no clue about what.

He is looking in the wrong console. An MCP app widget runs in its own iframe, under an HTML `sandbox` attribute and a restrictive Content-Security-Policy (CSP) that allows almost nothing external. The `build-mcp-app` skill of the mcp-server-dev plugin in anthropics/claude-plugins-official advises that, when in doubt, you open the iframe's own devtools console and not the main app's, because CSP violations log there. Once he sees the violation, he can match it to a listed fix: a `style-src` block calls for a `<style>` tag, a `font-src` block for system fonts, and an `img-src` block for a `data:` URL in the tool result.